**Task: compare six competitors from their public materials and write one summary. Single agent or multiagent on Claude Managed Agents?**

Go multiagent. Parallel research across sources is a good fit for a multiagent session (beta), and so is reading large amounts of material without filling the coordinator's context. The coordinator, the agent that delegates, gives each competitor to a subagent. Every subagent works in its own thread with a fresh context window, threads run in parallel in the same container, and only each report comes back. You write no orchestration code: the coordinator gets delegation tools automatically, and your client still creates one session and reads one stream. An agent that answers questions one at a time should instead work out each answer itself.